A QA tester has a few minutes with a new build of a book-club iPhone app that hosts live video discussions through Zoom's Video SDK. He needs a short list of checks that show whether the basics work before anyone digs further.

The Zoom plugin's Video SDK iOS 5-Minute Preflight Runbook, published in Anthropic's knowledge-work-plugins repository for use before deep debugging, lists three quick probes:

- Token issuance and the join flow succeed once end-to-end.
- Audio/video publish-subscribe operations complete with the expected callbacks.
- Leave/rejoin works without leaked listener or stream state.

The tester can run them in that order: obtain a token and join once, publish and subscribe to audio and video while watching the callbacks, then leave and rejoin while looking for leftover listeners or stream state.